An afternoon went into trying different query options on one connection. The developer of a translation-review console wanted a single feed carrying the live typing of the lead agent and all four language helpers, yet only the lead agent's words ever arrived in real time.

No option will change that. In Claude Managed Agents (beta) multiagent sessions, live text previews are thread-scoped. A thread is one agent's own event stream, and a child thread's previews are delivered only on that child's stream. They are never cross-posted to the session-level stream, whose previews stay scoped to the primary thread, the coordinator's. Whatever parameters are passed, the session stream won't show a subagent's live text.

The console needs a connection per helper it wants to watch:

```
GET /v1/sessions/{sid}/threads/{tid}/stream?event_deltas%5B%5D=agent.message
```

Those previews cover only plain assistant text written in that thread.